A cloud architect at a federal agency has approval to start a Claude pilot and needs the setup sequence for her ticket. Anthropic's April 2, 2025 announcement gives three steps for using Claude in a FedRAMP High or DoD Impact Level 2 (IL2) environment on Google Cloud's Vertex AI. First, she sets up a Google Cloud environment with Assured Workloads configured for FedRAMP High or IL2; Assured Workloads provides enhanced security and compliance controls designed for government workloads. Second, she accesses Claude models through the Vertex AI Model Garden. Third, her team begins building with Claude using the Vertex AI API endpoints. Because the models are fully managed and serverless, the agency does not need to provision or manage infrastructure for them.